**Watching or silencing an agent team's progress**

While a lead-and-helpers team works, a periodic status line shows three numbers: seconds elapsed, agents still running, and task-tool calls made across the team. An agent counts as running when its status is "active" or "waiting". This output comes from the Claude Cookbook's Python notebook "Multi-agent teams under latency pressure and budgets", published September 18, 2026. To change the interval in seconds, set `PROGRESS_EVERY`, and to silence the lines, set it to `None` or `0`. The task that prints them is `report_progress`, which `run_team` starts like this:

```python
progress = asyncio.create_task(report_progress())
```